**Q: Do the URL paths change on Claude Platform on AWS, or can my request routing stay as it is?**

The endpoints stay as they are. Claude Platform on AWS, the Anthropic-operated service that you reach through an AWS account, uses the same API endpoints as the first-party Claude API. Only three parts of a request differ:

1. **Base URL.** Requests go to a regional hostname of the form `aws-external-anthropic.{region}.api.aws`.
2. **Authentication.** AWS supplies this layer, either as SigV4 request signing or as an API key.
3. **Workspace header.** `anthropic-workspace-id` identifies the workspace that the request targets.

Routing code that builds `/v1/{endpoint}` paths can therefore be left alone. Your changes belong wherever the host, credentials and headers are set.